**`managed-mcp.json`, `managedMcpServers`, `allowedMcpServers` and `deniedMcpServers`**

These names cover the three mechanisms that Claude Code administrators use to control MCP servers. The `managed-mcp.json` file deploys a fixed set of servers. The `managedMcpServers` managed setting provides servers alongside the ones users add themselves. The pair `allowedMcpServers` and `deniedMcpServers` filters what users configure. Each restriction pattern that Claude Code supports uses one or more of these mechanisms.